# Worked example: four bugs in one Unity video app

Suppose a developer is building a Unity app on the Zoom Video SDK and hits four problems in turn. Each step below applies the advice of "Unity Common Issues", the troubleshooting guide in the Zoom plugin for Claude, found in Anthropic's `knowledge-work-plugins` repository.

**Bug one: a documented call cannot be found.** The developer read about an API in the native SDK docs, but it seems absent in Unity. The guide's check is to look it up in the Unity wrapper reference, since the native docs alone do not confirm it. If the wrapper turns out not to support the feature, the developer writes fallback logic for it.

**Bug two: session events stop arriving.** The developer verifies that the token is valid and reviews the order in which the wrapper's events are bound. The remaining check concerns the scene lifecycle, which must not drop handlers that are still active.

**Bug three: the platform build has a permission problem.** Here the developer opens the build settings for the target platform and confirms the microphone and camera permissions. The re-test takes place on a clean device, where the permission prompts are fresh.

**Bug four: the display is wrong after someone leaves and comes back.** This falls under rendering and state mismatch. Following the guide, the developer resets participant objects on leave and rejoin transitions and has the scene take its state from SDK events, so that the two stay synchronized.